**`updated_at` on a Compliance API remote session**

`updated_at` is a `date-time` string on each session in the Compliance API's List remote sessions response (`GET /v1/compliance/apps/sessions/remote`). It tells when the session was last modified, written as an RFC 3339 timestamp in UTC. The sessions it describes are Cowork sessions that run in Anthropic-managed cloud environments.

```json
"updated_at": "2026-01-02T03:04:05.000000Z"
```